**Q: Where does the API version go for Claude via Google's `:rawPredict`?**

It goes in the JSON request body. Anthropic's example of the Claude Messages API on Google Cloud (Google managed) sets the version as a body field instead of sending an `anthropic-version` HTTP header:

```json
{
  "anthropic_version": "2026-10-21",
  "max_tokens": 1024,
  "messages": [{"content": "Hello, world", "role": "user"}]
}
```

Watch the spelling: the body field is `anthropic_version` with an underscore, whereas the header in the Microsoft Foundry, Amazon Bedrock and Google Cloud (Anthropic managed) examples is `anthropic-version` with a hyphen. The only headers in the Google managed example are `Content-Type: application/json` and `Authorization`.